A sleep equipment supplier is expanding into new territory, and its owner needs to know what Medicare requires for CPAP devices there. She assumed that Medicare lookup tools were built only for doctors and coders.

The CMS Coverage connector in Claude fits her work too. Durable medical equipment (DME) suppliers can look up Local Coverage Determination (LCD) policies by geographic region for wheelchairs, oxygen systems and CPAP devices. Other roles benefit as well. Policy researchers can compare regional LCD variations and track national coverage decision-making. Medical affairs and market access teams can research coverage landscapes for devices, procedures and treatments. Clinical trial investigators can verify Medicare coverage of procedures and services used in research protocols. For all of them the scope is Medicare Part B, without Part D formularies or Part A inpatient coverage.